Points lost for style alone are what a successor model can expect when an eval's expected answers came from the Claude model it is meant to replace and scoring is by match to those answers. Each difference in manner from the current model counts against the newcomer, and the current model's lead is built into the test. No comparison of A with B should take A's outputs as its reference answers. The flaw is gold derived from the incumbent, and it is at its worst in a migration.